When a legal entity contributes to the Anthropic Terraform project, it is counted as one Contributor together with every entity that controls it, that it controls, or that is under common control with it. This grouping is part of how the project's Individual Contributor License Agreement (CLA) v2.2 defines "You": the party making the agreement with Anthropic, PBC, being either the copyright owner or a legal entity that the copyright owner has authorized.